The brief-section-drafter skill, published in Anthropic's claude-for-legal litigation-legal plugin, does not decide strategy. Its instruction for a fork in the argument is: "If there are two ways to argue the issue, flag both and let the partner choose." Claude, working under this skill, is meant to identify both approaches for the reviewing partner rather than pick one on its own.